**Trade-offs of Claude Managed Agents versus the Messages API**

*Q: Downsides of moving a large job from the Messages API to Claude Managed Agents?*

There are two trade-offs to weigh.

The first concerns getting your material to the job. With Claude Managed Agents, files must be uploaded, or a GitHub repository must be mounted. If your job works through a folder of reports, plan for uploading them. If it works through code kept on GitHub, plan for mounting that repository.

The second is maturity: Managed Agents is in beta.

Which of the two matters more depends on the job. For a task built around many input files, the upload or mount step is the one to think through first.